**Q: Where do I see Claude spend by cost code, and why do some rows just say "Private project"?**

For project tags (beta, Claude Enterprise plans), go to Organization settings > Usage > Spend by project. Choose your tag in the "Group by" menu, narrow with the "Period" and "Product" menus, and click "Export CSV" to download. Data runs through the end of yesterday (UTC). Viewing requires Primary Owner, Owner, or a custom role with Analytics view and Billing view access.

Private projects are shown as "Private project" on this page and in the CSV, and projects on the new version of projects (beta) show that way on the page too. The names of private projects aren't hidden everywhere: the Analytics dashboard, the Analytics API, and the Compliance API still show them.